The `eager_input_streaming` tool field, which makes Claude's tool input stream unbuffered, is available on Amazon Bedrock, but older deployments there have rejected it. Bedrock deployments of Opus 4.5 / 4.6, Sonnet 4.0 / 4.5, and Haiku 4.5 have returned a 400 error on the field. If that happens, drop the field from the tool definitions sent to that deployment. The tool's input then follows the default behavior, in which each parameter is buffered and validated before it is emitted.